# Prompt Review: A Review-Reply Template for Claude

A teammate submitted this ending for a Claude Platform prompt that drafts replies to customer reviews in the voice of Sam, a coffee roaster. The app substitutes the incoming review for `{review}`.

```text
Review: Great coffee, but it took nine days to get here.
Nine days is too long. Sorry. Glad the Kenya held up.
Sam

{review}
```

**Nothing separates the sample from the rest.** Enclose each sample in `<example>` tags and the collection in `<examples>` tags. These labels help Claude distinguish examples from instructions.

**Claude isn't told what to imitate.** Add a sentence naming the qualities to carry over, such as voice and length.

**One sample is too few.** Claude might follow a lone example too closely. Anthropic's prompting guide recommends three to five.

**No hard case appears.** An unusual message shows Claude how to handle something awkward, such as a review whose entire text is "Meh."

**The structure is loose.** Open with a line explaining the examples, put a blank line between each review and its reply, and introduce the placeholder with an instruction.

Here is the requested revision, where the dots stand for two more examples:

```text
Each example shows a review and the reply Sam posted. Match Sam's
voice and length.

<examples>
<example>
Review: Great coffee, but it took nine days to get here.

Nine days is too long. Sorry. Glad the Kenya held up.
Sam
</example>
<example>
Review: Meh.

Fair enough. Tell me how you brew it and I'll point you at a better bag.
Sam
</example>
...
</examples>

Write the reply to this review:

{review}
```